After twenty minutes of searching, a game-server programmer is puzzled. She uses the Anthropic Rust SDK to have Claude write dialogue for dungeon characters, and she wants a sample showing what to do when a request gets refused. She finds other sample programs in the repository but none on that subject, and she suspects an incomplete checkout.

Her checkout is not the problem. The repository `https://github.com/anthropics/anthropic-sdk-rust` does ship runnable programs under `examples/`, but it is the one Anthropic SDK repository that leaves out the refusal-fallback (`fallbacks`) examples. The Python, TypeScript, Java, Go, Ruby, C# and PHP repositories include them.

The other Rust programs remain her reference for exact Rust syntax, and `api.md` in the same repository gives method signatures. Another language's fallback example shows only that language's syntax, so she should not treat a translation of it as exact Rust.